Rotation and replacement are treated differently once a workspace is encrypted under your own key. New key material inside the same key is fine. A different key is not possible on that workspace, and on Claude Platform the way to use one is to create a new workspace. The key can't be removed either, and a Claude Platform workspace holding one can't move to **Legacy ZDR**. All of this follows from the rule that attaching a customer-managed key (CMEK) is permanent.